Yesterday Kenji had Claude Code clicking through his staging site in the browser. This morning `/chrome` isn't available, starting with `--chrome` doesn't help, and Claude has no browser tools. He is about to reinstall everything.

Before he does, he should ask his organization's admin. Claude Code 2.1.260, released on September 3, 2026, changed Claude in Chrome, the browser integration, to follow the organization's Claude in Chrome admin setting. When an admin turns that setting off, three things become unavailable in Claude Code: the `--chrome` flag, the `/chrome` command and the browser tools.

If that is what happened, the decision lies with the admin setting and not with Kenji's installation. For administrators, the change means that turning off Claude in Chrome for the organization also removes browser access from Claude Code on this version.